**Q: My understanding is that the Java version of the claims example in Anthropic's Code Modernization Playbook keeps the old business steps and adds a few new ones. Is that accurate?**

A: That's accurate. The original C program called `validate_claim`, `calculate_payout` and `update_status` after reading a claim. In the playbook's illustrative Java migration, the `processClaim` method keeps those three steps in the same order: it validates the claim, calculates the payout and updates the status. It then adds modern elements by publishing a claim event and saving the claim through a repository.

```java
public ClaimRecord processClaim(ClaimRecord claim) {
// Preserved business logic with enhanced error handling

    validateClaim(claim);
    calculatePayout(claim);
    updateClaimStatus(claim);

// Modern additions: async processing, event publishing
    publishClaimEvent(claim);
    return claimRepository.save(claim);
}
```